How many tokens did a single inference call consume? In the Claude Managed Agents beta, the answer comes once the call finishes. The beginning of the call is marked by `span.model_request_start`; completion is marked by `span.model_request_end`, and that second event includes the token counts. They sit in a field named `model_usage`, which appears as `modelUsage` in Java and PHP and as `ModelUsage` in C# and Go.